Hillclimb reports compute row-level scores from `examples[].results`, so a hand-entered aggregate for one of those metrics has no effect: the UI disregards it. A figure that exists solely as a summary, with no per-example results, does have a home. It goes in the optional `metrics` map on the hillclimb/v2 `Variant`, keyed by metric id.

```json
{ "id": "v1", "metrics": { "coverage": 0.8 } }
```